During testing, a wine shop's prototype assistant quoted a price that appeared nowhere in the inventory and tried to add a bottle with a made-up item code. The developer patched it with a warning in the prompt and doesn't trust the patch.

Two rules in the Claude for commerce shopping agent target these failures. First, the agent states products, prices, availability, and store terms only from tool results in the conversation. A price has to come back from a tool before the agent quotes it. Second, cart writes accept only product IDs that a catalog or order tool returned in that session. A fabricated code is not accepted, and neither is an ID that no catalog or order tool has returned in the current session.

Claude for commerce is an open-source blueprint at https://github.com/anthropics/commerce-agents. The developer can fork the reference shopping agent and implement its backend interface over the shop's catalog and order services.